Verifying a newly added managed MCP server in Claude Desktop on 3P takes two checks. After saving or deploying the configuration, the administrator looks in Claude Desktop to confirm that the server connects. To see which tools the server offers, or to read the error it returns, the administrator opens the in-app configuration window and clicks **Test this connection**.